**Q: I'm the admin setting up Claude Tag and about to hook up our first tool. What do the setup guides for each service actually walk me through?**

Claude Tag has per-service connection guides for admins, and each one covers a single service. A guide gives you three things. First, it explains how to create the credential as a dedicated identity, meaning an account that belongs to Claude and not to you. Second, it tells you what to paste into the connect form. Third, it gives the **Allowed websites** value, which is the URL to allow for that service. The guides don't explain the model behind connectors, such as credential types, Agent Proxy, allowed websites and bundles. That background is on the Give Claude access page.